Someone has volunteered to look over the parish newsletter's proofreading script, which calls the Claude API. There are no usage logs, no usage and cost reports, and nobody remembers the bill. Reading the code, she finds a long style manual pasted into every request and a handful of tool schemas, and she is tempted to write "saves 35%" beside the manual.

A profile built purely from request-building code carries no specific savings figures, neither dollars nor percentages. Each cost lever, meaning one change that could lower spend, goes into a relative bucket or an order-of-magnitude band:

- Caching the stable prefix: largest
- Removing or deferring the inlined manual: medium
- Trimming tool schemas: small

The buckets still put the shortlist in order. A percentage becomes claimable once app-side `usage` logs or a reported bill total exist, and a dollar range labeled `measured` needs the usage and cost reports.